The login link on a catering-quote website has grown into a long string of parameters, and its developer would rather post them first and send the browser a short reference. A `false` beside `request_uri_parameter_supported` in Claude's discovery document makes him doubt that this is allowed.

It is, through a pushed authorization request (PAR). In signing in with Claude, a Beta Service whose endpoints can change, the flow has two steps:

1. Send the authorization parameters in the body of a request to `https://auth.claude.com/v1/oauth/par`. It returns a `request_uri`.
2. Put that `request_uri` in the authorization URL, `https://auth.claude.com/oauth/authorize`.

The `false` value covers something narrower: `auth.claude.com` won't fetch an authorization request from a URL that you host. A `request_uri` issued by the PAR endpoint still works.